Porting an environment's network settings from one Anthropic SDK to another changes how the host list is written. In Claude Managed Agents (beta), this list applies under `limited` networking, and web search and web fetch return nothing if it has no hosts. Go and C# code calls it `AllowedHosts`. PHP and Java code calls it `allowedHosts`. Both are language-specific forms of the name `allowed_hosts`.